**Q: What's `seeds.json` for in tfcompat, and when do I need to edit it?**

In anthropics/terraform-provider-anthropic, the breaking-change tool `tfcompat` generates configurations by searching the schema of the older provider build. Some provider settings are valid only together, such as the AWS ones and the Google Cloud ones, and `tfcompat` takes those from `seeds.json`. The file sits at `tools/tfcompat/seeds.json` and is passed with the `-seeds` flag. Whenever you add a new provider setting of that kind, one that is valid only together with others, add a seed for it to the file.